A grant-writing tool puts declined drafts in a queue and resends them unchanged an hour later. The developer would like a different Claude model to handle those drafts instead.

Resumable Messages (beta, header `resumption-2026-10-08`) supports this when the refusal's `stop_details.resumption.type` is `available_on_other_model`. The hourly queue is too slow, because the retry has to be sent within 5 minutes.

The retry is the same request with these changes. Copy the token from `stop_details.resumption` into the request's `resumption.token`. Set `model` to a model that a fallback credit retry allows, since the resumption token takes the place of the fallback credit token. Leave `fallbacks` out, even if the refused request included it. The tool also chooses whether `messages` includes the turn's complete blocks, which decides whether the new model takes over or starts again.